While following a worked example on merging two ranked search lists, Tomás, a student writing his first retrieval app, saw the constant set to 1. A few lines later, the code used 60. He wondered which one was a typo.

Neither is. In Claude Academy's course Building with the Claude API, the lists are merged by reciprocal rank fusion (RRF), with the formula `RRF_score(d) = Σ(1 / (k + rank_i(d)))`. The constant `k` is often set to 60. The worked example uses k = 1 only because the results are clearer, giving scores such as 0.833, 0.75 and 0.583. The course's Python `Retriever` class keeps the common value as the default of its `k_rrf` parameter:

```python
def search(self, query_text: str, k: int = 1, k_rrf: int = 60):
```

Tomás can use 1 for arithmetic by hand and leave `k_rrf` at its default of 60 in code.